**How do the maintainers decide whether a new feature gets into the Computer Use Demo?**

The contributing guidelines for the Computer Use Demo, in Anthropic's anthropics/claude-quickstarts repository, list six criteria that maintainers apply to new features:

1. Adherence to coding standards
2. Ease of use as a reference implementation
3. User experience
4. Applicability to a wide audience of developers
5. Minimization of third-party dependencies
6. Not promoting a product or service

Acceptance of a feature addition remains at the sole determination of the maintainers. If you want to discuss a feature idea, or you need clarification on the contribution policy, the guidelines ask you to open a GitHub issue.